**Q: Phone calls from Claude via BoldTrail: how?**

The BoldTrail plugin for Claude can start a phone call with a contact, and one of two things follows. BoldTrail either connects the call or returns the number. Your call settings decide which outcome you get, so two agents making the same request may see different results if their settings differ. Calling is one of three ways the plugin offers to reach a contact, alongside sending a text and sending an email. BoldTrail account settings are not available through the plugin, and a BoldTrail account is required to use it.